`GET /v1/compliance/activities` reads the Compliance API Activity Feed on Claude Platform on AWS. Send it over HTTPS, sign it with your AWS credentials (the signature is not shown here), and replace `{region}` with the region of one of your workspaces:

```http
GET /v1/compliance/activities?activity_types%5B%5D=anthropic_access
Host: aws-external-anthropic.{region}.api.aws
anthropic-version: 2023-06-01
```

The query string is optional and limits the response to Access Transparency events. Leave its brackets encoded as `%5B%5D`, or the signature won't match.